# Supported models versus valid pairs in the advisor tool

Two separate lists decide whether an advisor setup works on Claude Platform. The advisor tool, in beta, lets an executor model (the one doing the task) consult an advisor model for strategic guidance mid-generation. One list says which models a platform supports for the feature. The other says which advisors a given executor accepts.

**Platform support.** Claude Platform on AWS lists 15 models: Claude Fable 5.2, 5.1 and 5; Claude Opus 5.6, 5.5, 5, 4.8, 4.7 and 4.6; Claude Sonnet 5.6, 5.5, 5 and 4.6; and Claude Haiku 5.5 and 4.5. The Claude API lists 19, adding Claude Mythos 5.2, Claude Mythos 5.1, Claude Mythos 5 and Claude Mythos Preview. On each of these platforms, the Messages API and Managed Agents share one list, and both are in beta.

**Pairing.** A Claude Haiku 4.5 executor accepts 17 advisors: Claude Mythos 5.2, 5.1 and 5; Claude Fable 5.2, 5.1 and 5; Claude Opus 5.6, 5.5, 5, 4.8, 4.7 and 4.6; Claude Sonnet 5.6, 5.5, 5 and 4.6; and Claude Haiku 5.5.

Subtracting those 17 from the Claude API's 19 leaves two models. The first is Claude Haiku 4.5 itself. It is supported on the Claude API and on Claude Platform on AWS, yet it can't advise a Haiku 4.5 executor, whose only Haiku option is Claude Haiku 5.5 (`claude-haiku-5-5`). The second is Claude Mythos Preview, which the Claude API lists for both APIs, which Claude Platform on AWS omits, and which a Haiku 4.5 executor doesn't accept as advisor. An invalid pair returns a `400 invalid_request_error` that names the pair.